**Thinking summaries in a stream, and when usage detail arrives**

A thinking summary is a summary of the reasoning that Claude does before answering. A Claude API application can stream it, displaying the summary as it arrives and the answer afterward. Writing the summary is free of charge, though the full thinking is billed as output tokens. During streaming, `output_tokens_details` arrives only in the final `message_delta` event. Its `thinking_tokens` value is the share of `output_tokens` spent on thinking, as in this `usage` object from a response:

```json
{
  "usage": {
    "input_tokens": 64,
    "output_tokens": 505,
    "output_tokens_details": {
      "thinking_tokens": 163
    }
  }
}
```